Ines, a site reliability engineer, begins each shift with a script that pulls repositories and opens dashboards. The last step is manual: she switches to VS Code, waits for it to start if it was closed, and clicks around until a Claude conversation is open.

The Claude Code VS Code extension offers a URL that a shell alias or script can open:

```text
vscode://anthropic.claude-code/open
```

Opening it brings up a Claude Code tab in the focused VS Code window. If VS Code isn't running, it starts first, so her script needs no separate launch step. Ines works on Linux and adds this line at the end of the script:

```bash
xdg-open "vscode://anthropic.claude-code/open"
```

When she has several VS Code windows open, the one with focus receives the tab.